`engine.create` is the hook through which a Claude Code mod adds or withholds a `$` noun, and since version 2.1.323 the mod must hook it by name to do so. A `*`, namespace or negated hook on `engine.create` now only observes. The same release made validation fail a mod whose `engine.create` hook isn't written in the one accepted form, while installed mods keep loading.

```
claude plugin validate
```